To keep fine-grained tool streaming in a Claude Sonnet 5.6 request that uses the `computer_toolset_20260801` computer use toolset, configure it tool by tool: set `eager_input_streaming: true` on the user-defined tools that need it. The request-wide approach fails here with a 400 error. If you see that error after adopting the toolset, check for and remove the beta header `fine-grained-tool-streaming-2025-05-14`.